# Preferred and Discouraged Patterns in anthropic-sdk-typescript

The CLAUDE.md of the Anthropic SDK for TypeScript often states a convention as a pair: one construct to use and a familiar alternative to avoid.

| Situation | Use | Avoid |
|---|---|---|
| A check fails, or options can't be combined | `TypeError` | bare `Error` |
| A value is out of range | `RangeError` | bare `Error` |
| Formatting a caught value | `castToError`, or `e instanceof Error ? e.message : String(e)` | `(e as Error).message` |
| Detecting an abort | `isAbortError(err)` from `src/internal/errors.ts` | `instanceof` |
| Logging | `loggerFor(client)` | `console` |
| An async function is aborted | `signal.throwIfAborted()` | returning early |
| Private members | `#name` | the `private` keyword |
| Loosely known return type | `unknown` | `any` |
| Narrowing a union | the discriminator | a structural cast |
| The type checker is wrong | `@ts-expect-error` with a reason | `@ts-ignore` |

Some rows carry conditions or stated reasons. The standard error types apply where any JavaScript library would use them; `buildHeaders`, for example, does this for a header name that isn't a string. A bare `Error` is discouraged because callers can't tell it apart from anything else. `@ts-expect-error` is chosen because the suppression fails when it stops being needed.

The abort row has one exception: an async generator, and nothing else, returns quietly. Abort listeners themselves need two measures together. They are added with `{ once: true }` and are also removed when the work finishes, since `once` removes a listener only when the signal really aborts.

The casts `as never` and `as unknown as` are to be avoided unless absolutely necessary.